**From premise to learning goals in "DRI-ing Your Career"**

The webinar "DRI-ing Your Career", dated October 13, 2026 on claude.com, takes its name from the term Directly Responsible Individual (DRI) and applies it to a person's working life. It is a session in the "Guest Lecture: Leadership in Engineering" series, in which the speakers give their own views rather than Anthropic's.

Its description begins from a premise about the job market. A career always belonged to the person living it, the description argues, but while the market was hot there seemed to be no need to think about that. Now, it says, the need is there.

A limit accompanies the premise. Because the topic is personal, the description says, "there are no clear answers". The session instead promises structures and prompts, with which attendees can work out for themselves what makes sense for them.

Three learning goals are listed for attendees:

1. **Goal setting.** Attendees set a career goal that is genuinely within their control and begin to plan it using a simple framework. The webinar's term for such a goal is a "proximate objective".
2. **Feedback.** Attendees learn to get more from feedback by separating the parts to act on from the parts to set aside.
3. **Moving on.** Attendees learn to recognize the signals that the time has come to move on.